Python 3.10 is the oldest Python version that v1 of the Anthropic Python SDK supports. The minimum rose from 3.9, so a project still running on Python 3.9 has to move to Python 3.10 or later as part of migrating from `0.x` to v1. No other part of the environment has to change, and Pydantic v1 and Pydantic v2 both remain supported. The command below installs v1 of the SDK.

```sh
pip install --upgrade "anthropic>=1,<2"
```